"Data Availability Boundaries" in the Zoom plugin's Contact Center reference deals with requests to access in-progress chat messages or other live interaction internals in Zoom Contact Center. Its answer pattern is to distinguish near-real-time events from post-engagement reporting APIs and to set expectations early when an in-progress data surface is unavailable. Workflows should be designed around available lifecycle events and finalized engagement data.